**Code review: a strict tool for Claude Opus 5.6**

The change adds a tool to a Claude API request and turns on strict tool use. Strict tool use (`strict: true`) is the structured outputs feature that holds tool inputs to their schemas. Its sibling, JSON outputs (`output_config.format`), governs the response format and is not involved here.

```json
{
  "name": "file_ticket",
  "description": "Call this when the user reports a bug",
  "strict": true,
  "input_schema": {
    "type": "object",
    "properties": {
      "summary": {"type": "string", "x-order": 1},
      "assignee": {"type": "string", "nullable": true}
    },
    "required": ["summary", "assignee"],
    "additionalProperties": false
  }
}
```

**`x-order` and `nullable`:** Neither keyword belongs to JSON Schema, and Claude Opus 5.6 and Claude Sonnet 5.6 answer such a schema with a 400. The SDKs will not clean this up, since they leave these keywords in strict tools and raw schemas. Delete `x-order`, and check other tools whose schemas come from an MCP server, Pydantic's `json_schema_extra` or Zod's `.meta()`.

**Nullable assignee:** Write the property this way:

```json
"assignee": {"type": ["string", "null"]}
```

If `assignee` later gains an `enum`, `const` or `allOf`, switch to `anyOf` with a `{"type": "null"}` branch.

**Tool count:** A single request to Claude Opus 5.6 or Claude Sonnet 5.6 can include at most 256 strict tools. Count the tools marked `strict: true` if more are added to this request.